The IDC Quanta plugin for Claude covers market intelligence, one of its two areas alongside technology sourcing. With it, a user can ask Claude about market size, growth and forecasts; vendor revenue, share and rankings; IT and vertical spending; MarketScape positioning; and competitive strategy. The plugin's marketplace listing describes it as grounded in live IDC data, and an IDC subscription is required.